**The Fibery plugin for Claude**

The Fibery plugin is listed in the Claude marketplace at claude.com/marketplace/plugins/fibery-connector. According to its listing, it does two things: it connects Claude to the user's workspace in Fibery, a modular work platform, and it teaches Claude how to build there. A user can then describe a process, such as a roadmap, a CRM, hiring or OKRs, and get it set up in Fibery.